**Chaining tool calls with Claude**

Chaining tool calls means that Claude completes a complex task through a sequence of tool requests. Each request arrives as a tool use block, the part of an assistant message that asks for a tool to be run. After receiving one tool's result, Claude continues with another message containing a further tool use block for the next step. The Python reminder example in the Claude Academy course on Claude with Google Cloud's Vertex AI demonstrates this: `add_duration_to_datetime` was called first, followed by `set_reminder`.